**Q: Once I've mapped everyone's messaging, what openings should I be hunting for? I'm using Anthropic's product-management plugin.**

The plugin's competitive-brief skill tells you to look for four kinds of positioning gaps and opportunities.

Unclaimed positions are value propositions that matter to buyers but that no competitor owns. Crowded positions are claims every competitor makes that have lost their meaning. Emerging positions are new value propositions driven by market changes, and the skill's examples are AI, remote work and compliance. Vulnerable positions are claims that competitors make but cannot fully deliver on.

A value proposition here means the outcome a product promises its customers.